# Runbook: turning off model reply records in self-hosted Claude Managed Agents

## What the records are

For every model reply, the self-hosted Claude Managed Agents server, which you run alongside its database, keeps a record. The default lifetime is 45 days, and deleting the session doesn't remove the record. Its purpose is lookup: an administrator can trace a reply to its session and to the people behind it. Conversation content is never part of it. It holds IDs, plus people's identifiers under single sign-on, and those identifiers can be email addresses.

## What you give up

Setting `store.model_request_retention_days` to `0` stops new records and permanently deletes existing ones from your database. After that, the server has no way to find the session behind a reply.

## Procedure

1. Upgrade every server to the latest release. An earlier release fails to start when it has this setting, so the upgrade must come first.
2. Set `store.model_request_retention_days` to `0`.
3. Restart your servers.
4. Allow time for deletion. The records are usually gone from the database within 2 hours of the last restart.

## Copies that remain

Database backups keep their copies of the records. A similar limit applies to deleting a session through the API: the delete doesn't reach database backups, exported logs and traces, or anything that the agent wrote to a memory store. On Kubernetes, the session's `/workspace` volume can outlast the delete as well.